One still picture is all that the Claude API uses from a multi-frame animation, which made a file swap possible in one Anthropic measurement. For the September 24, 2026 prompt cache runs on Claude Sonnet 5.5, the triage job's single animation was replaced with a PNG showing its opening frame, and the input token count was identical. The rule behind the swap concerns animated GIFs: the API uses only their first frame.